**Do live sessions notice when their environment changes underneath them?** I maintain the Claude Managed Agents environments for our team, and I both edit and retire them fairly often.

They don't notice either action. An update, sent as `POST /v1/environments/{id}`, reaches only containers that are created afterwards, so a session that already exists holds on to the configuration it began with. An archive, sent as `POST /v1/environments/{id}/archive`, makes the environment read-only and blocks new sessions from referencing it, yet existing sessions go on running. The flip side is that neither call works as a way to push a fix into a session in flight or to halt it. Of the two, archive needs more care, because it is permanent and has no unarchive.